A developer on a newsletter-drafting tool reuses an old PHP function as a request hook for Claude calls. Its third parameter is an optional log label, and that parameter now receives an object she never passed.

The Anthropic PHP SDK gives every middleware (code run around each HTTP request) a third argument: the request's `Anthropic\RequestOptions`, combining the client's options with those of the individual call. Since the SDK fills that slot on every call, a callable that uses it for something else has to be rewritten. The label can move into a closure variable:

```php
$hook = function ($request, \Closure $next, ?RequestOptions $options = null) use ($label) {
    error_log($label);
    return $next($request);
};
```

Declaring `?RequestOptions $options = null` is also how middleware reads an option such as `fallbackState`. The object must not be modified, because all middleware and all retries of that request share it.